**True or false: five claims about migrating to Claude Opus 5.6**

**1. "Our computer use agent runs `computer_20251124` on Amazon Bedrock with Claude Opus 5.5, so it will work after the model ID changes."**
False. Claude Opus 5.5 and Claude Sonnet 5.5 accept that tool on Amazon Bedrock, but Claude Opus 5.6 answers with a 400 error. Declare `computer_toolset_20260801`, drop the earlier version's beta header, and update the agent loop.

**2. "An MCP connector server named `billing-api_2` needs no change."**
True. Claude Opus 5.6 accepts short names of ASCII letters, digits, hyphens and underscores. It rejects `localhost:8080`, which has a colon. For other names, a test request settles the question, and a 400 error lists the rules.

**3. "A forgotten `speed: "fast"` from Claude Opus 4.6 code costs nothing."**
False. Claude Opus 4.6 can accept it and run at standard speed, but where Claude Opus 5.6 has fast mode, those requests are charged at premium prices.

**4. "On Microsoft Foundry, speed follows the deployment."**
True. A `claude-opus-5-6` deployment gives standard speed. Teams coming from Claude Opus 5.5 who want fast mode keep `claude-opus-5-5-fast`.

**5. "Updating the text editor tool from Claude Opus 4.1 only takes a new `type`."**
False. Both `text_editor_20250124` and the name `str_replace_editor` are replaced, giving the only version that Claude Opus 5.6 accepts:

```python
tools = [{"type": "text_editor_20250728", "name": "str_replace_based_edit_tool"}]
```

Code that uses the `undo_edit` command has to go as well. An upgrade from `code_execution_20250522` to `code_execution_20260521` is worth considering at the same time.